**Q: I'm writing the system prompt for a docs-fixing agent in Claude Managed Agents and want to spell out which tool handles each step of shipping a change for review. What should I tell it?**

Give it three steps, in this order:

1. Make the edits in the `github_repository` mount, the copy of the repo on the sandbox's filesystem.
2. Push the branch using the `bash` tool from the prebuilt toolset.
3. Open the pull request by calling `create_pull_request`, a tool of the GitHub MCP server.

The last step only works if the agent declares the GitHub MCP server. The mount offers filesystem access only, so an agent with the repo mounted and no GitHub MCP server lacks the tool that finishes the sequence.